Treat an organization's attestation for a security control as a managed entity, and the right event class follows. The Anthropic Compliance API reports attestation updates as the Security posture activity `org_security_control_attestation_updated`. The Open Cybersecurity Schema Framework (OCSF) 1.6.0 has a class for operations on managed entities, in the Identity & Access Management category (`category_uid` `3`). Map the activity to that class, Entity Management, by setting `class_uid` to `3004`.